Imagine workers in self-hosted Claude Managed Agents that have a route to an internal system meant for only a few callers. If those workers serve an environment in a shared deployment, anyone with a role there can start a session in it and use the same route, along with the files those workers can reach. The server API key also opens all environments. Restricting the system to its intended callers requires a separate deployment for that trust level, and the same applies to trusted versus untrusted code.